`api.anthropic.com` is the Anthropic API's host, and it doesn't belong in your Claude Tag bundles when Claude Code sessions run behind the self-hosted Agent Proxy (public beta). A bundle is a named set of access, such as connectors and allowed domains. Keep the host out of both the allowed domains and the credentials in your bundles, including by way of a wildcard such as `*.anthropic.com`. Otherwise, requests to it can fail with repeated 401s.